`user_profile_id` in the Claude API's Create External Key request binds the new key to a user profile, which represents one of your customers. The example passes an ID with the `uprof_` prefix, and the response echoes that value in its own `user_profile_id` field. The binding cannot be changed later, and a bound key attaches only to a Workspace with the same user profile. Omit the field only for your organization's own key, never for a customer's.

```json
"user_profile_id": "uprof_01SDCCSbTxrXDpWc1phhtcfK"
```